Amara has her nonprofit's Portkey address and a key on her clipboard, and a test laptop open in front of her. She can't find where the desktop Claude app takes them.

In Claude Desktop on third-party (3P), the place is **Developer > Configure Third-Party Inference…**. In the **Connection** section she sets **Inference provider** to **Gateway**, then fills in the **Gateway credentials** card:

* **Credential kind**: **Static API key**, or **Helper script** for an executable that prints the credential.
* **Gateway base URL**: the gateway's address, without `/v1` at the end.
* **Gateway API key**: with **Static API key**, the gateway key, or a placeholder if the gateway has none.
* **Helper script**: with that credential kind, the absolute path to the helper.
* **Gateway auth scheme**: **Bearer**, the default, or **x-api-key**.

Single sign-on users follow a separate setup in place of these steps.